**Q: Our internal plugin's usage fell off in the analytics export, though the team swears they use it daily. Where could those numbers have gone?**

Check Get Plugin Usage for entries whose `plugin_name` is `third-party`. On November 20, 2026, the Claude Enterprise Analytics API began rolling out a new session rule for Chat and Cowork unified. For chats that the change had reached, the API did not get the names of some plugins that Anthropic did not make, such as an organization's own. Those plugins could appear under the value `third-party`.

A filter on your plugin's name would miss that usage. Other counts from the plugin usage endpoint could also be higher or lower after the change.